A registry coordinator at a teaching hospital is evaluating a tool that pulls structured fields out of clinical notes. Its rules look strict, and she wants to know whether they come from experience or from caution alone.

The tool is the clinical-note-extract skill, in the healthcare plugin of Anthropic's GitHub repository anthropics/healthcare. Her answer is in its reference file `failure-modes.md`, a catalog of eight failure modes. The file says that each worker rule in `rules.md`, and the orchestrator's completion report in SKILL.md, exists because the failure it prevents was observed and measured in real chart-abstraction work at academic medical centers. Workers are the subagents that each read one note. The catalog is a table, so she can read across each row: the failure, what it looks like, and the rule that prevents it.